# Reference: Anthropic's `COMPACT_PROMPT` for Computer Use Agents

LLM-based compaction condenses an agent's whole conversation into a summary before the history is dropped, keeping the user's request, events so far, completed work and the resume point. A few recent screenshots accompany the summary. Anthropic's May 13, 2026 guidance, covering the Claude 4.6 family (Opus 4.6, Sonnet 4.6, Haiku 4.5) and Opus 4.7, gives an example summarization prompt named `COMPACT_PROMPT`, which begins:

```text
Your task is to create a detailed summary of this conversation that
will REPLACE the conversation history. The agent will continue working with only this
summary and a few recent screenshots as context.

CRITICAL: Preserve ALL user instructions verbatim. User instructions are the most
critical element. If they are lost, the agent will deviate from the task.
```

Before summarizing, the model is told to extract every instruction, requirement and constraint, decide whether the task is a repeatable workflow, and trace actions chronologically. The summary must contain everything needed to continue without re-reading the original conversation. It has eight required parts, each aimed at a failure mode:

| Part | Purpose according to Anthropic |
|---|---|
| User Instructions | Prevents task drift; holds every "DO NOT", "ALWAYS", "MUST" instruction and any corrections |
| Task Template (repeatable workflows) | Lets the agent keep iterating without re-deriving the workflow |
| Constraints and Rules | Keeps the agent from violating rules it already knew |
| Actions Taken | Tracks past progress |
| Errors and Fixes | Prevents retrying failed approaches |
| Progress Tracking | Prevents restarts and skipped items |
| Current State | With Next Step, gives an unambiguous entry point |
| Next Step | States exactly what to do to continue |